**Are the ready-made workers for self-hosted sandboxes generally available on any model yet?**

No. The prebuilt self-hosted workers for Claude Managed Agents are in beta on every model. A worker is the process you run on your own infrastructure to claim queued sessions and execute their tool calls. The prebuilt options are the `ant` CLI worker and the SDK workers for Python, TypeScript and Go.

Choosing a different model doesn't move you off the beta. Whether your agent uses `claude-opus-5-5`, `claude-sonnet-4-6` or `claude-haiku-5-5`, the workers that run its sessions in a self-hosted sandbox have the same beta status.